A mobile developer is an hour into a Claude Code session in his app's folder when he realizes that the bug sits in a neighbouring folder holding the server code. He wants the same session to continue from that other folder, and he doesn't want the move to throw away the cached prompt.

The `/cd` command does this. Added in version 2.1.169 of Claude Code, Anthropic's agentic coding tool, it moves a session to a new working directory, meaning the folder that the session operates in. The move happens without breaking the prompt cache mid-session. He uses `/cd` inside the running session to switch to the server folder and carries on with the bug there, with no need to start a second session.